**Server tool seems stuck until my tests finish**

*Here's a weird one. With async tools on the Claude Messages API, Claude called the wait tool and a server tool in the same response. My code parked the wait call until the test run ended, and the server tool did nothing that whole time. Why?*

The server tool was waiting on you. A `server_tool_use` or `mcp_tool_use` block with no result runs only when your application sends the next request, and leaving the wait call unanswered means that no request goes out.

Holding a wait call is the normal pattern when Claude has nothing else to do. The exception is a response with `stop_reason` `tool_use` that also has an unfinished server tool or MCP connector call. Answer the wait call with the other `tool_use` blocks in one `user` message.